A financial analyst has a draft report with dozens of independent claims, and each one has to be checked against supporting files. She has been directing Claude through them one turn at a time, and the conversation is struggling to keep track of all the helpers and their findings.

Dynamic workflows, a Claude Code feature, are meant for tasks that need more agents than one conversation can coordinate. Claude does not orchestrate the job turn by turn. It writes an orchestration script in JavaScript for the task at hand and passes that script to the Workflow tool. The tool's runtime then executes the script in the background, and the script spawns the subagents that do the checking.

She needs Claude Code CLI v2.1.154 or later. She should also budget for more tokens, since many subagents use substantially more than a single-agent session.